**When a vendor memo should sound like yours and show its weak spots**

If a vendor review draft from Claude Cowork does not follow your preferred structure or voice, give Claude something to imitate by placing an example you like in the folder it works from. If the difficulty is knowing which parts deserve the closest check, ask Claude to mark them. The wording for that request is "flag anything you're not confident about," added to the review prompt.